Sometimes an eval for a Claude API application shows an obviously weaker model, prompt or configuration beating an obviously stronger one on a particular case. The reversal is occasionally real, but a faulty case or a faulty grader is much more likely. An auditor hunting for eval bugs can direct close reading at exactly these cases. The eval health checklist for Claude Platform refers to them as inverted items and treats them as a smoke test.